The simple streaming loop for Claude Managed Agents in Python matches `agent.custom_tool_use` events and has an `ask` branch, the code that answers an approval pause, for custom tools alone. Built-in tools and MCP tools are not covered as the loop is written. To support them, add an `ask` branch for their calls too. If nobody is watching the run, the answer should be `deny`; answering `allow` to every paused call is never appropriate.